**Q: Our audit committee met last week. My understanding is that the board-minutes skill only looks at future calendar events, so it would miss that one?**

Not necessarily. In Step 1, identifying the meeting, the board-minutes skill in Anthropic's corporate-legal plugin looks 30 days forward first. If it finds no upcoming meeting, it then looks 14 days back, because minutes are often drafted after the fact. The search requires an authorized calendar connector and matches terms such as "Board of Directors", "Board Meeting", "Audit Committee", "Compensation Committee", "Comp Committee", "Nominating", "Nom/Gov", "Governance Committee" and "Special Committee". Last week's audit committee meeting would fall inside the backward window, provided no upcoming meeting turned up first.